**Q: We're on Claude Platform on AWS. Since it's AWS, I should use IDs like `global.anthropic.claude-opus-5-6`, correct?**

No, that is the Amazon Bedrock ID. Claude Platform on AWS uses the Claude API model IDs rather than Bedrock-style ones, so Claude Opus 5.6 is `claude-opus-5-6` and Claude Haiku 5.5 is `claude-haiku-5-5`. Where the Claude API has an alias for a model, Claude Platform on AWS takes the dateless form.

The model lifecycle differs from Bedrock's as well. Claude Platform on AWS follows Anthropic's first-party model lifecycle, whereas Bedrock sets its own dates. When you write configuration or plan for retirements, treat the two as separate platforms despite both involving AWS.